A type checker guards every commit to a public-transit trip planner written in Python. Its developer wants typed request data while capturing a timetable server's tools and freezing them for the next call.

The MCP connector (beta) lets the Claude Messages API use remote Model Context Protocol servers, and the Python SDK has types for it in `anthropic.types.beta`. A server entry holds `"type": "url"`, `url`, `name` and `authorization_token`. Pinning needs `mcp-client-2026-09-15` or `mcp-client-2026-11-21`.

```python
import anthropic
from anthropic.types.beta import (
    BetaMessageParam,
    BetaRequestMCPServerURLDefinitionParam,
)

client = anthropic.Anthropic()
servers: list[BetaRequestMCPServerURLDefinitionParam] = [
    {
        "type": "url",
        "url": "https://example-server.modelcontextprotocol.io/sse",
        "name": "example-mcp",
        "authorization_token": "YOUR_TOKEN",
    },
]
messages: list[BetaMessageParam] = [
    {"role": "user", "content": "Which lookups can you run?"},
]

first = client.beta.messages.create(
    model="claude-opus-5-6",
    max_tokens=1024,
    betas=["mcp-client-2026-09-15"],
    mcp_servers=servers,
    tools=[{"type": "mcp_toolset", "mcp_server_name": "example-mcp"}],
    messages=messages,
)
listing = next(b for b in first.content if b.type == "mcp_tool_listing")

second = client.beta.messages.create(
    model="claude-opus-5-6",
    max_tokens=1024,
    betas=["mcp-client-2026-09-15"],
    mcp_servers=servers,
    tools=[
        {
            "type": "mcp_toolset",
            "mcp_server_name": "example-mcp",
            "tools": [
                {
                    "name": t.name,
                    "description": t.description,
                    "input_schema": t.input_schema,
                }
                for t in listing.tools
            ],
        },
    ],
    messages=messages,
)
```

The `mcp_tool_listing` block supplies each tool's `name`, `description` and `input_schema`. The second response contains no such block, as the server isn't asked.